A plant setting up Claude for Manufacturing may find that none of the scheduled data exports the plugin reads have been created. Anthropic's onboarding interview guide calls this "common, and not a dead end." The remedy is a written request that IT can act on with no follow-up call, stating each field with its type and unit, the format and encoding of the file, how it is named, where it lands, how often, which time window it spans, and how late or corrected records are handled. This document is called the export request specification.